**Planning a schema before the first thread turn**

Picture an agent that returns a bug triage record on turn one and would like to return a release checklist on turn five. On a single message thread (Claude API beta, header `message-threads-2026-08-12`), that swap isn't available, because a later turn can't change the structured output format. The SDK helper that manages the thread takes the format once, at the moment you create it. Work out the shape that the thread's turns need beforehand, and supply it as the output format when you build the helper.